"Bug fixes and reliability improvements" is the whole changelog entry for some Claude Code releases, with no itemized list beneath it. Two versions described this way are 2.1.350 and 2.1.351, which followed the detailed 2.1.349 release. A reader checking `CHANGELOG.md` in Anthropic's Claude Code repository for what those two versions added will find only that one phrase under each heading.